**Q: An agent pushing commits to my branch makes me nervous. How would I know what PR Steward did, and can I make it quit?**

PR Steward, the Claude Ship agent that works on failing checks, merge conflicts, and review feedback, reports on itself. After every push, it leaves a comment describing what it changed and how to undo it. You can also direct it through comments. To steer its work, comment `@claude` followed by an instruction. To have it step back, comment:

```
@claude stop
```

So you have a written record of each push with a way to reverse it, plus two comment forms: one for redirecting PR Steward and one for calling it off.